**Avoiding a neutral feature dump from Claude Cowork**

A comparison that only catalogs two products' features side by side never says who comes out ahead. To force a position on each row, give Claude Cowork three outcomes to sort into: your wins, the competitor's wins and the draws. A prompt line such as "Build a structured comparison: where we win, where they win, and where it's a draw" does this. The technique is to ask for a verdict, not a list.